Claude Agent, the coding agent integrated into JetBrains IDEs, operates directly within JetBrains' AI Chat interface. It reaches the IDE's functionality through the JetBrains MCP server. With this native access, developers can navigate codebases, execute searches and apply refactorings without switching contexts. Anthropic's case study lists native IDE access among the key advantages of the integration.